A ceramicist who has sold only at craft fairs wants to open an online shop and would like help building it, ideally with a look at the storefront before customers see it. Claude Duet, Anthropic's proactive agent app, can set up, design, and manage a user's Shopify store. It works with Shopify through the connectors and plugins in the Claude Marketplace, which link Claude Duet to the tools a business runs on. The preview she hopes for was announced as a future addition. In its article introducing Claude Duet, Anthropic described as "coming soon" a richer visual editor that will let users design their storefront and preview it before anything goes live. Setup, design, and management of the store were listed as things Claude Duet can already do.